A cookbook publisher's Go tool has Claude convert measurements through several tool calls, and an editor wants each intermediate message checked before the run continues. Today the code calls `RunToCompletion()` and sees the final response alone. The developer assumes that seeing more means abandoning the Anthropic Go SDK's beta tool runner, the helper that automates the tool use loop.

The runner can be stepped instead. `NextMessage()` advances it one step at a time, and `All()` iterates over each message in the conversation; with either, the code reads every message to inspect or validate it. When a check calls for a change, the runner's public `Params` field lets the code adjust the next request. The publisher keeps the runner from `client.Beta.Messages.NewToolRunner`, swaps the single call for stepping, and edits `runner.Params` between steps as needed.